**Q: We're adding a jurisdiction. If I make the edit from the product-legal plugin in claude-for-legal, it stays local to that plugin, doesn't it?**

It doesn't. Jurisdictions are part of the shared profile, along with company name, industry, practice setting and stage. The `/product-legal:customize` skill in Anthropic's claude-for-legal repository tells Claude to write changes to those fields to the shared company file:

```
~/.claude/plugins/config/claude-for-legal/company-profile.md
```

Claude is also instructed to tell you how far the edit reaches, with this note: "This change affects all 12 plugins — any plugin that reads your jurisdiction footprint now sees [new value]." An edit to your jurisdictions made from the Product Counsel plugin is therefore visible to the other claude-for-legal plugins that read that information.